**Briefing: what Perplexity's Aarash Heydari said about Claude**

Aarash Heydari, infrastructure engineer at Perplexity, spoke for the company in Anthropic's customer story about the conversational answer engine. His remarks, made when Perplexity offered Claude 3 Haiku, Claude 3 Opus and Claude 3.5 Sonnet, covered four topics.

**Answer quality.** Heydari said: "Claude has consistently demonstrated a remarkable capacity for reasoning and provides well-balanced answers." He also reported that Perplexity's users liked the tone in which Claude delivered its responses.

**Customization.** Perplexity had customized Claude so that its outputs matched the company's ideal vision of how an answer should be presented. Heydari noted that the uncustomized results were already strong: "But even out of the box, the answers from Claude 3 Opus are excellent, and our users are happy with them."

**Pairing with retrieval.** RAG stands for retrieval-augmented generation, an approach in which a model answers using information retrieved for the query. Heydari said that by integrating Anthropic's most advanced Claude models with Perplexity's RAG system, the company had found a "winning formula" that helped it meet the needs of free and paid users.

**Plans.** Perplexity was excited, Heydari said, to work with Anthropic on further customizing the Claude 3 models so that they would behave in ways tailored specifically to its service. In his words, "There is immense potential in using Claude as a base model so that we can serve our users in the best possible way."